**`CreateZoomVideoSDKObj()`, `getSessionInfo()` and the user getters**

`CreateZoomVideoSDKObj()` returns the `IZoomVideoSDK*`, the SDK object of the Zoom Video SDK for Linux. Its method `getSessionInfo()` returns the `IZoomVideoSDKSession*`. The session has three user getters: `getMyself()` yields the current user as a single `IZoomVideoSDKUser*`, while `getAllUsers()` and `getRemoteUsers()` each yield an `IVideoSDKVector<IZoomVideoSDKUser*>*`.

```cpp
IZoomVideoSDK* sdk = CreateZoomVideoSDKObj();
IZoomVideoSDKSession* session = sdk->getSessionInfo();
IZoomVideoSDKUser* myself = session->getMyself();
IVideoSDKVector<IZoomVideoSDKUser*>* all = session->getAllUsers();
IVideoSDKVector<IZoomVideoSDKUser*>* remote = session->getRemoteUsers();
```